**Catching a Claude Code runner that has gone quiet**

*How do I alert when a self-hosted runner stops checking in for work?*

Use the sample rule `ClaudeRunnerPollStale`. In Claude Code self-hosted environments (public beta, Team and Enterprise plans), a runner is the process that executes cloud sessions on your hosts, and it reports `claude_code_self_hosted_runner_last_poll_age_seconds`, measured since its last successful poll. The rule raises a warning once that value has stayed over 60 seconds for two minutes:

```yaml
- alert: ClaudeRunnerPollStale
  expr: claude_code_self_hosted_runner_last_poll_age_seconds > 60
  for: 2m
  labels: {severity: warning}
  annotations:
    summary: "Runner {{ $labels.pod }} has not polled in >60s"
```

It belongs to the `claude-code-self-hosted-runner` group. The 60 is a sample threshold, so tune it for your fleet.